`UseCache` is a field on `WebFetchTool20260318Param`, the struct through which the Anthropic Go SDK provides the web fetch tool. Setting it to `anthropic.Bool(false)` bypasses the cache. Like other Anthropic-defined tools, the param is wrapped in `ToolUnionParam` through its matching `Of*` field before it goes into the `Tools:` field of a Claude API request.

```go
fetch := anthropic.WebFetchTool20260318Param{
    UseCache: anthropic.Bool(false),
}
```